**Q: Do I have to pass my Voyage API key into the Python client every time I construct it?**

No. As the embeddings guide in Anthropic's Claude Cookbooks shows, a Voyage AI client created with no arguments automatically uses the `VOYAGE_API_KEY` environment variable. Install the package first:

```bash
pip install -U voyageai
```

Then create the client:

```python
import voyageai

vo = voyageai.Client()
```

Passing the key directly is the alternative, for cases where you haven't set the environment variable or would rather supply it in code:

```python
vo = voyageai.Client(api_key="<your secret key>")
```

Either form gives you a client object that you can use to embed your texts.